# Decision guide: how far does an Enterprise Admin API key reach?

A Claude Enterprise organization normally sits under a parent organization, and one parent can hold several linked organizations. The reach of an Enterprise Admin API key depends on its scopes, the named permissions selected on it. Most scopes work only in the organization where the key was created. Three families can go beyond it: Compliance API scopes, group scopes, and the audit scope.

**The job stays inside one organization.** Create the key in that organization, which is where most scopes act.

**The job reads Compliance API data from every linked organization.** Create the key at admin.claude.com. For a new key, that is the only route by which Compliance API scopes, such as `read:compliance_activities`, extend to all linked organizations. These scopes also work only while the Compliance API is on.

**The job reads or edits groups.** Use `read:rbac_groups` to read and `write:rbac_groups` to change. A group is owned by the parent organization, and the linked organizations share it, so these scopes operate on shared objects.

**The job is a security audit using `read:org_audit`.** The primary owner has to create the key, since nobody else can. A new key with this scope is limited to the organization it was created in. An audit key that does reach all linked organizations has two cross-organization abilities: it reads the Compliance API of each linked organization, and it reads the Plugins API of those linked organizations that have access to that API.